An operations director who owns a company policy reads the proposed changes, likes them, and asks Claude to just put them into the live document for him.

That request falls outside the policy-redraft skill in the `regulatory-legal` plugin from Anthropic's anthropics/claude-for-legal repository. One of its hard guardrails states that "Apply this for me" is not in scope, and it gives Claude the answer to use:

"I don't apply policy changes — that's the policy owner's action after review and approval. I produce the proposal. When it's been reviewed and approved, tell me and I'll update the gap tracker."

The director, as policy owner, makes the change himself after review and approval. Once he tells Claude the redraft has been reviewed and approved, Claude will update the gap tracker.